The knowledge base of a Claude project is the set of uploaded documents that Claude references across all chats in that project. It appears on the right side of the project's main page under "Context" or "Files." A best practice is to keep it current by reviewing and updating it periodically, because outdated documents can lead to outdated responses from Claude.